**`--system-prompt` and `--append-system-prompt` in Claude Code Action v1.0**

`--system-prompt` and `--append-system-prompt` are two flags passed through `claude_args`, the Claude Code Action v1.0 input for Claude Code CLI arguments. They differ in what happens to the default prompt. `--system-prompt` replaces the entire default system prompt:

```yaml
claude_args: |
  --system-prompt "Focus on security"
```

`--append-system-prompt` adds text to the default system prompt and keeps Claude Code's built-in prompt. A v0.x `custom_instructions` value migrates to `--append-system-prompt`, which matches the v0 behavior of appending.